Staff who wonder whether an administrator can read their Claude chats should know two things about Team and Enterprise plans. First, people with the Owner or Admin role have no way to browse conversations in the app. Second, conversation content can still be reached through a few routes, and the organization decides who holds them. One route exists on both plans: the Primary Owner, a role held by one person per organization, can run the organization-wide data export of all conversations.